**Review notes on a Claude API tool loop and its JSON handling**

The change under review is a Python service with fine-grained tool streaming turned on. These two application helpers drew comments.

```python
import json

def on_tool_input_chunk(chunk):
    return json.loads(chunk)

def run_tools(tool_calls):
    return execute(tool_calls[0])
```

**Comment on `on_tool_input_chunk`.** Fine-grained tool streaming delivers a tool's input as it is written. What the client holds at a given moment may be partial JSON or invalid JSON, and `json.loads` will raise on it. Collect the text, attempt the parse, and give the failure case an explicit path.

**Comment on `run_tools`.** Only the first call is executed. With parallel tool use, Claude may put several tool calls in one response, and the rest are dropped here. There are two fixes. Either run every call and format the results by the rules that keep parallel calls working, or disable parallel calls so that the one-call assumption is deliberate.

**Comment on the final answer.** The change description says the service asks for JSON in the prompt and then checks the shape by hand. Structured outputs fit this need: they are configured with `output_config.format` and enforce a schema. The feature involves compiling a grammar and caching it, which the author should read about before rollout.

Please keep the two JSON concerns apart in the revision. Schema enforcement is the job of structured outputs, while tolerating incomplete tool input during fine-grained streaming remains the client's job.